Versine, the money plugin for Claude, lets each user decide which actions Claude is allowed to take. The control is a set of fine-grained permissions, and it is configured from the settings of the Versine app. The plugin's tool list also includes one named `get_permissions`.